Several TRES Finance sub-transactions may lack a fiat price at once, each recorded as a `missing_fiat` financial issue. One call can price them all: every issue contributes a request whose `assetClass` is its `assetClass.id` written as a string and whose `timestamp` is its `tx.timestamp`.

```json
{
  "requests": [
    { "assetClass": "4272", "currencies": ["USD"], "timestamp": "2018-06-18T19:13:45Z" },
    { "assetClass": "9082", "currencies": ["USD"], "timestamp": "2020-11-27T20:06:54Z" }
  ]
}
```

Results go to the user, and the bulk fiat edit waits for confirmation. The tres-cost-basis skill (TRES Finance plugin for Claude Code) directs Claude to do this with `getBatchStatelessPricingByAssetClass`.